Organization settings are where an admin chooses which GitHub repositories get two of the tools in Claude Ship, the pull request product Anthropic released in beta on November 23, 2026. The choice is made per repository. The two parts enabled this way are Code Review and PR Steward, the agent for failing checks, merge conflicts and review feedback.